# Worked example: a 60-minute limit and a closed laptop

A Linux build host has this in `/etc/claude-desktop-ssh/settings.json`:

```json
{"unattendedLimitMinutes": 60}
```

The setting stops the host's remote server and its Claude Code engines after 60 minutes with no connection from Claude Desktop. Priya uses Claude Desktop 6.6395.0 in an SSH remote session there, the SSH server has default settings, and her engine has a `/loop` task scheduled.

**13:00 to 15:00.** Priya is in meetings while her laptop stays awake and connected. None of these two hours counts, because the count doesn't run while Claude Desktop is connected, whether or not anyone is at the device.

**15:00.** She shuts the lid. Counting starts when the host notices that the connection is gone, which takes about 5 to 16 minutes after a closed lid or a lost network. The count therefore begins between roughly 15:05 and 15:16.

**15:40.** The laptop wakes and reconnects. The minutes counted so far are discarded, since each reconnection starts the count over.

**16:00.** The lid closes again, so a fresh count begins between about 16:05 and 16:16.

**16:50.** The `/loop` task comes due and the engine starts a long turn by itself. The count carries on unchanged; such a turn can't pause or restart it.

**About 17:05 to 17:16.** The limit arrives with the turn unfinished, and the turn ends with the engine.

**Next morning.** Priya sees `Claude Code on <host> stopped before finishing`. Her conversation is intact, but the turn, its shell commands and its background tasks are lost. She can select **Try again** or send a message to carry on.